**I've maintained support bots for years, and launch is never the end of the work. My understanding is that the Quickchat AI plugin lets me change the Agent from Claude, and isn't limited to reporting on it. Correct?**

Correct. The Claude marketplace listing for Quickchat AI names four parts of the customer support AI Agent that you can improve without leaving Claude: its knowledge, its settings, its AI Actions and its Procedures. AI Actions and Procedures are the listing's own capitalized terms. The same plugin lets you review the Agent's conversations, CSAT (customer satisfaction) and handoffs, so both the review and the improvements are done in Claude.